**Showing an organization's own tips in Claude Code**

An organization that wanted its own tips to rotate next to Claude Code's built-in ones got support for that on August 26, 2026, in version 2.1.247. Tips could be written as entries with the fields `id`, `text`, `cooldownSessions` and `priority`, and the release also added `label` and `tipsFile`. All of these belonged to the setting `spinnerTipsOverride`.